**We built an internal plugin and it's already out to everyone. How do I ship version two?**

Push the change to the plugin's Git repository, since a push is how you release an update. What happens afterward depends on how the plugin was rolled out, and on a Team or Enterprise plan there are two routes. With organization settings on claude.ai, which put the plugin on members' accounts for chat and Cowork, people get the update once your marketplace (the repository that lists the plugin) syncs. With Claude Code managed settings, which install the plugin on developers' machines, Claude Code updates it when auto-update is on for that marketplace. If you used both routes, check both mechanisms.